`disableBundledSkills` is a boolean key in Claude Desktop's managed configuration, and its job is to disable bundled skills and workflows. Claude Desktop v1.15962.0 added it on 2026-06-25. The flat name is what an administrator sets as an MDM (mobile device management) key through a plist or the registry. For local-file or bootstrap remote configuration, the JSON equivalent keeps the same name and nests it under `workspace`, giving the path `workspace.disableBundledSkills`.

```json
{
  "workspace": {
    "disableBundledSkills": "<boolean>"
  }
}
```